A streamed Claude reply can end in a refusal even though the SDK client was given fallback models. That is expected for certain refusals, which aren't retried during streaming, and it is why streaming code keeps its stop-reason check. Other refusals are retried, and then events from the fallback model are added to the same open stream. Both outcomes are part of how client-side fallback, a beta SDK middleware, behaves with streams.